**Q: Caching works for a returning user of our Claude API app, but each new user starts cold. Shouldn't they all share one entry?**

They can only share if the prefix is byte-identical, and two per-user patterns in Python code prevent that. The first is an f-string that interpolates a session ID or user ID into the system prompt, which gives every user a prefix of their own. The second looks like this, with a tool set that varies by user:

```python
tools=build_tools(user)
```

Tools render at position 0, ahead of `system` and `messages`, so a differing tool set means nothing at all caches across users. Keep the tools and system prompt the same for everyone, and put user-specific details after the last `cache_control` breakpoint.